**Who can reference a vault**

Anyone able to start sessions in a workspace can reference the vaults there. In Claude Managed Agents (beta), that makes the workspace the line that separates secrets, so two workloads trusted to different degrees need their vaults in different workspaces. Each workload should also be confined to a single workspace. An API key scoped to that workspace does this, but it is the fallback. The better option, where available, replaces the long-lived key with short-lived Claude API access tokens: a Workload Identity Federation rule enabled only in that workspace.